Developers looking for training on retrieval with Claude can follow a Claude Academy sequence that introduces Retrieval Augmented Generation (RAG), then turns to strategies for chunking text and to text embeddings. It next presents the full RAG flow and its implementation, adds BM25 lexical search, and ends on a multi-index pipeline. The sequence is part of "Building with the Claude API" under the module name "RAG and Agentic Search".